**Toggle won't budge. What next?**

*Need the Compliance API off. Can't change it ourselves. Options?*

Ask Anthropic. When your organization can't turn off the Compliance API on its own, the route is your Anthropic account team or Anthropic support at https://support.claude.com.

The usual way to disable it is the **Compliance API** toggle used during setup. That self-service route isn't available to a Claude Console organization with Enterprise Frontier Safeguards, since Safety Cases and Access Transparency need the Compliance API.

Before making the request, keep the cost in mind: activity and transcripts that aren't captured while the Compliance API is off can't be recovered later. Activity Feed events recorded earlier aren't deleted.